**What you write and what the Anthropic SDK does: dividing the work of federation on Google Cloud**

Workload Identity Federation (WIF) gives a Google Cloud workload a Claude API access token in return for a Google-signed identity token. An application built on an Anthropic SDK supplies a token provider and a few identifiers, and the SDK handles the exchange and the renewals.

**You write the provider.** It is a function that returns a fresh identity token from the metadata server. In Python it takes no arguments and returns a `str`, and it is handed over uncalled:

```python
import os
import anthropic
import google.auth.transport.requests
import google.oauth2.id_token
from anthropic import WorkloadIdentityCredentials

AUDIENCE = "https://api.anthropic.com"


def fetch_google_identity_token() -> str:
    request = google.auth.transport.requests.Request()
    return google.oauth2.id_token.fetch_id_token(request, AUDIENCE)


client = anthropic.Anthropic(
    credentials=WorkloadIdentityCredentials(
        identity_token_provider=fetch_google_identity_token,
        federation_rule_id=os.environ["ANTHROPIC_FEDERATION_RULE_ID"],
        organization_id=os.environ["ANTHROPIC_ORGANIZATION_ID"],
        service_account_id=os.environ["ANTHROPIC_SERVICE_ACCOUNT_ID"],
        workspace_id=os.environ.get("ANTHROPIC_WORKSPACE_ID"),
    ),
)
```

**You set the identifiers.** The rule, organization and service account IDs are read with `os.environ[...]`, while the workspace ID is read with `os.environ.get(...)`.

**The SDK exchanges and renews.** Before expiry it invokes the provider again and redoes the exchange, with no timer in your code. The option that enables this differs by language:

| SDK | Option |
|---|---|
| Python | `identity_token_provider` |
| TypeScript | `identityTokenProvider` |
| PHP | `identityProvider` |
| C# | `IdentityTokenProvider` |
| Go | `option.WithFederationTokenProvider()` |
| Java | `IdentityTokenConfig` |
| Rust | `.identity_token()` |

Pass a provider wherever the option accepts one. Shell scripts carry the renewal duty themselves: one that runs longer than the access token's `expires_in` needs a timer that triggers a refresh and a new exchange.